**Time limits for `bash` and MCP tool calls**

The `bash` tool and MCP tools keep their time limits when a Claude Managed Agents session uses async tools (beta). A `bash` call has about 5 minutes. An MCP tool call has about 4 minutes, or about 5 if the MCP server keeps streaming its response. Async tools change the value of a single limit, the time limit for a call that becomes an MCP Task.